**Multiple tool calls in one Claude API response**

Multiple tool calls can appear in a single Claude API response. Each one is a separate tool use block, the kind of block in which Claude asks your application to run a function. If a user asks "What's 10 + 10 and what's 30 + 30?" and a calculator tool is available, Claude might respond with two such blocks: one for 10 + 10 and another for 30 + 30.